`GET /v1/compliance/organizations/{organization_id}/security_posture` is an endpoint of the Claude Compliance API, titled "Get an organization's security posture". It gets an organization's security controls together with the current results of those controls. The path parameter `{organization_id}` determines which organization the request is about.

```
GET /v1/compliance/organizations/{organization_id}/security_posture
```